Claude Tag's OpenID Connect (OIDC) discovery document and its JSON Web Key Set (JWKS) supply what a verifier needs to check the identity tokens Claude presents through Federated agent access:

```text
https://identity.anthropic.com/agents/.well-known/openid-configuration
https://identity.anthropic.com/agents/jwks.json
```

The first address is the discovery document. The second holds the signing keys and is the `jwks_uri` that the discovery document names. Both are public, and fetching them requires no authentication.